**`AnthropicBedrock` region handling and async raw responses in v1.0**

`AnthropicBedrock`, in the Anthropic Python SDK, stopped defaulting to `us-east-1` in version 1.0 (August 20, 2026). With no AWS region configured, it began raising an error. That release also changed the async client, where a result obtained through `.with_raw_response` had to be parsed with an await:

```python
# response is a .with_raw_response result on the async client
parsed = await response.parse()
```